**Incident review: a PHP ticket-triage job that broke after switching to Microsoft Foundry**

*Background.* A nightly job used Claude through the Anthropic PHP SDK, version 1.22.0, to sort support tickets. It relied on two SDK conveniences. One was the beta tool runner, `$client->beta->messages->toolRunner()`, which drives the tool-calling loop. The other was a `StructuredOutputModel` class, the SDK's helper for structured output.

*The change.* The team replaced `Anthropic\Client` with the Foundry client, one of three cloud clients that the SDK supports, along with Amazon Bedrock and Google Vertex AI.

*First problem.* The patch called `new Foundry\Client()`. That constructor is private. The fix used the factory method, supplied `baseUrl` (either `baseUrl` or `resource` is required) and set `ANTHROPIC_FOUNDRY_API_KEY`, the variable that holds the key.

```php
use Anthropic\Foundry;

$client = Foundry\Client::fromEnvironment(
    baseUrl: 'https://<resource>.services.ai.azure.com/anthropic/v1',
);
```

*Second problem.* The tool runner was unreachable. Through at least version 1.22.0, `Foundry\Client` has no `->beta`. The job was rewritten around a manual tool loop, in which the application's own code handles each tool call and sends the follow-up request.

*Third problem.* Over the same range of versions, `Foundry\Client` does not take `StructuredOutputModel` classes. The class was replaced with a raw schema.

*Options rejected.* Moving to Bedrock would not have restored either helper, because `MantleClient` has both of the same limits through at least 1.22.0. Someone also proposed handing the loop to the Agent SDK, but the Agent SDK is not available for PHP.